**Q: I assumed that limiting Claude's browsing to certain sites meant building an agent first. We only make plain Messages API calls. Are we stuck?**

No agent is needed. The Messages API supports web domain restrictions directly. In the request, find the `web_search` or `web_fetch` tool that you are passing and set one of these fields on it:

- `allowed_domains` names the only hosts that the tool can reach.
- `blocked_domains` names hosts that the tool can never reach.

To keep search results to your own help site, for instance, put that site's domain in `allowed_domains` on the `web_search` tool. The feature is Available in the Messages API for all models. Claude Managed Agents is a separate route to the same fields, set on an agent toolset instead of on a tool in the request.